**Worked example: Ray's Thursday payment run**

The Payment Run reference of the ap-processor skill, part of Anthropic's Small Business plugin, illustrates its rules with a made-up proposal for an owner named Ray. The run covers 11 bills totaling USD 22,140.

*Late bills.* The skill ranks already late bills first, noting how late they are and any relationship risk. Ray has two past due: Johnstone at USD 1,880 (18 days) and Ferguson at USD 940 (7 days).

*Discount.* Early-pay discounts worth taking come second, ahead of bills due within the run window (normally the next 7 to 14 days) and ahead of everything else, which is held. Ray has one: Watsco, USD 6,200 at 2/10 (2 percent off for paying within 10 days), worth USD 124 if paid by Friday. Claude is told to show the dollar value and not the terms code. The reference makes the same conversion elsewhere: 2/10 net 30 on a USD 10,000 bill is USD 200 for paying 20 days early.

*Held bills.* Three are held, each with a reason. Two have quantity variances and one has an unreadable total.

*Cash.* When `cash-flow-snapshot` data is available, Claude is to show the balance after the run and whether payroll clears; without it, Claude is to say plainly that the data is missing. In Ray's case the snapshot shows USD 31,400 left, and payroll of USD 18,900 clears on the 15th.

The approval is then put as one question: "That's USD 22,140 out on Thursday, leaving USD 31,400 against an USD 18,900 payroll on the 15th. Send it?"